**Q: If a candidate's numbers improve during a `hillclimb` run, it gets adopted, right?**

An improved number is only half the test. The Claude API skill's `hillclimb` command proposes one change per round and runs the full evaluation set. It keeps the change only when the number moved and the mechanism it predicted also shows in the usage data. When Anthropic's tau2-bench retail search of September 6, 2026 kept `low` effort on Claude Opus 5, its status line included:

`mechanism confirmed (output tokens -34% with calls flat)`

The search stops after three consecutive rounds bring nothing, then confirms the winning configuration on fresh runs. That last step matters: in the same search, a prompt edit kept at 79.8% on two runs scored 74.3% on three fresh ones.